The `aws-external-anthropic:` prefix marks the IAM actions used by the principal that signs in to the Claude Console to set up a customer-managed encryption key (CMEK) on Claude Platform on AWS. They map to tasks as follows:

- `aws-external-anthropic:AssumeConsole`: sign in
- `aws-external-anthropic:RegisterKey`: add a key
- `aws-external-anthropic:ListKeys` and `aws-external-anthropic:GetKey`: view keys
- `aws-external-anthropic:UpdateWorkspace` or `aws-external-anthropic:CreateWorkspace`: attach a key

Attaching also requires `kms:DescribeKey`, `kms:Encrypt`, and `kms:Decrypt` on the key itself.